# How to exit a workflow-following loop in TypeScript (Claude Managed Agents)

This how-to applies to the TypeScript SDK and the Claude Managed Agents beta, for a multiagent session whose agent can start dynamic workflow runs (runs that process work with many pieces). The goal is a loop that stops when the work is finished and no earlier.

1. Await `client.beta.sessions.events.stream(session.id)` to get the stream. Send the task only once the stream exists.
2. Put a label on the `for await` loop. A bare `break` inside `switch (event.type)` leaves only the switch, while `break loop` leaves the iteration itself.
3. On `session.status_idle`, exit when two conditions hold together: no run is open, and `event.stop_reason.type` equals `"end_turn"`.
4. On `session.status_terminated`, exit without consulting the set of open runs.

```typescript
const openRuns = new Set<string>();
const stream = await client.beta.sessions.events.stream(session.id);
await client.beta.sessions.events.send(session.id, {
  events: [{ type: "user.message", content: [{ type: "text", text: task }] }],
});
loop: for await (const event of stream) {
  switch (event.type) {
    case "workflow_run.created":
      openRuns.add(event.workflow_run_id);
      break;
    case "workflow_run.status_ended":
      openRuns.delete(event.workflow_run_id);
      break;
    case "session.status_idle":
      if (openRuns.size === 0 && event.stop_reason.type === "end_turn") break loop;
      // Any other idle: still waiting. Handle budget_reached and retries_exhausted here.
      break;
    case "session.status_terminated":
      break loop;
  }
}
```

The variable `task` holds the request text. Every idle event that fails the two-part test falls through to the plain `break`, and the loop goes on reading. The comment marks where your own handling of the `budget_reached` and `retries_exhausted` stop reasons belongs, since this loop does nothing about them apart from waiting.